The tunnel client limit matters when you replace the connect token of a Claude Enterprise MCP tunnel on Docker Compose. For a short time the host runs a second tunnel client beside the first, so the tunnel has to be below that limit before you begin. Run every step of the Docker Compose switch in a single shell, from the install's deployment directory.